After moving to a new workstation, a product manager notices that Claude already knows his team's naming habits and that several app settings match his old machine, yet some remembered details that he had paused are missing. He imported an export file from his previous device into Claude Desktop on third-party (3P) and confirmed that the file was his own.

All three observations match how the import works. Claude uses imported memory right away, including when scheduled tasks run. App preferences from the file apply right away as well, but only those that he hasn't set on the new device. Paused memory is treated differently: it is in the export file, but it isn't imported. Importing requires that the administrator has turned on `enabled` under `claudeAiImport`.